**Claude Console won't take the PEM I pasted for my MCP tunnel's CA. What does it accept?**

Check three rules. The content must be a `BEGIN CERTIFICATE` block, it must contain no private-key material, and a file must be 8 kB or smaller. If your PEM includes the key alongside the certificate, supply only the certificate.

To register it, open the tunnel's detail page, scroll to **Certificates**, and click **Add certificate**. Pick a `.pem`, `.crt`, or `.cer` file with **Choose file**, drag the file onto the text area, or paste the PEM block. Click **Add certificate** again. Success shows up as a fingerprint and expiry in the certificate list. MCP tunnels are in research preview on Claude Platform.